**Letting a language model see tools from several MCP servers**

A language model can only request actions it knows about, and an AI application may be connected to more than one Model Context Protocol (MCP) server. The application closes that gap by collecting the available tools from all connected servers and combining the results in one place that the model can access. With this overview, the model understands what it is able to do and produces suitable tool calls as a conversation proceeds. The merged collection is called the unified tool registry.